**Troubleshooting: board slides from a variance workbook in Claude Cowork**

These entries cover Claude Cowork tasks that build headline, drivers and outlook slides as a .pptx file.

**There is no variance workbook yet.** Connect NetSuite. This connector is optional for the slide task, and its role is to pull actuals directly from the general ledger (GL) when a workbook doesn't exist.

**You aren't sure where the deck was saved, or which files Cowork read.** Check the working folder, the single folder that you point Cowork at. Cowork reads from it and writes the .pptx back to it. The variance workbook, last quarter's deck and the list of known one-timers all belong there.

**The draft has a filler fourth slide.** Spell out each page in the prompt: a headline page with result vs plan, a drivers page with top movers above the materiality threshold (your cutoff for reportable variances), and an outlook page with what carries into the next quarter.

**Non-recurring items are mixed in with other movers.** Ask for the known one-timers to be called out on the drivers page. Leadership asks about them first, so the slide should separate them.

**The chart isn't the type the board is used to.** Name the type you want:

```
Use a waterfall on the drivers page
```

**Slides are crowded with backup detail.** Request speaker notes by adding this to the prompt:

```
put the supporting detail in the notes pane, not on the slide
```